# Handover memo: you now operate our Claude Enterprise MCP tunnel

Welcome to the rotation. The one job that nothing automates is replacing the tunnel's certificate authority (CA). The tunnel stack doesn't renew the CA, and requests through the tunnel fail once it expires. Here is how to work out what applies to an install that you didn't deploy.

**Look at the tunnel's page in claude.ai.** A **Beta** badge, a **Beta token**, or a missing **Connect tokens** section marks a research preview tunnel. For such a tunnel, read the guidance on upgrading from research preview before anything else.

**Read the configuration to learn what the deployer supplied.**

| Helm values | Docker Compose `setup` service | What was supplied | Procedure |
| --- | --- | --- | --- |
| Neither `caSecret` nor `serverCertSecret` | `--register-ca` | No certificate | Replace the CA that setup created |
| `caSecret` | `--ca-dir` | A CA and its key | Replace your own CA |
| `serverCertSecret` | No flag | A server certificate | Replace the CA of your server certificate |

An install applied with `kubectl apply` or Kustomize always belongs in the bottom row and follows the Helm steps.

**Derive the due date from the row.** For the top and bottom rows, the replacement has to be finished before the CA's expiry date. The middle row is stricter: with a supplied CA and key, the work must be complete more than 90 days before expiry. An install showing `caSecret` or `--ca-dir` therefore needs its calendar entry placed well ahead of the date on the certificate.

**Ask whether anything leaked.** If the replacement is prompted by an exposed credential, check the guidance on when to respond to a leak before you begin the procedure.